**One click or two to compact a Claude Code conversation in VS Code**

Compacting a conversation from the context indicator takes a single click on the indicator in one design of the Claude Code VS Code extension. In the other design it takes a second click, on **Compact**, after the click on the indicator. The one-click behavior goes with the **New Look** design setting turned off, and the two-step behavior goes with it turned on. That setting's full name is `claudeCode.newLook`.